**Questions and answers: what the Configuration Interaction Audit leaves to the user**

The Configuration Interaction Audit, part of the Claude Security plugin for Claude Code, has Claude search runtime options for dangerous combinations. Several decisions stay with the person running it.

**Could a weakened check be intentional?**
It could. One pattern the audit checks is mode crossover, in which debug, test or maintenance options weaken enforcement once mixed with normal serving options. Another is fallback downgrade, in which a compat or legacy option takes a path that skips the check of a strict option paired with it. When a combination might be a deliberate escape hatch (test, migration or recovery modes) and nothing documents the joint effect, Claude is to ask before reporting it as a finding.

**Who sets priorities when the analysis grows too large?**
The user does. If the security-relevant set or a single guard exceeds what can be exhaustively enumerated, Claude asks which mechanisms to prioritize, by exposure and never alphabetically.

**What happens when a combination looks exploitable in deployed software?**
Claude is told to flag it immediately and treat the details as sensitive. All reporting, coordinated disclosure included, is left to the user.

**Does Claude contact the upstream project?**
The audit says to stop before contacting upstream, filing a report or publishing anything externally, because the user does this. Its completion checklist also requires that no network access occurred.

**Are fixes applied to the code?**
They are not. The user's checkout is never edited, and fixes arrive as patch files under the stage's `fixes/` directory, reported as unverified. A fix for an unconfirmed finding carries the prefix from SKILL.md and enters no count.